An error-free load shows only that Claude Code accepted a plugin. It doesn't show that the plugin's skills, agents, or other components guide Claude as you meant them to. Finding that out takes a comparison: the same test cases, run with the plugin present and also with it absent, and a score for how the results differ. Claude Code performs this comparison through `claude plugin eval`, a command you run in the shell.